An Entra ID access token, issued by Microsoft Entra ID and sent in the `Authorization: Bearer {TOKEN}` header, authenticates a request to Claude in Microsoft Foundry. Such a token typically expires after 1 hour. When a request that relies on one fails with `401 Unauthorized`, make sure the token is valid and has not passed its expiry.